Mechanics at a car-repair garage type in symptoms and watch Claude's suggested checks appear on a workshop screen. The owner wants a readable notice when the service is overloaded mid-answer, while other API errors should still surface for debugging.

With the latest Anthropic Python SDK, an overload during a Claude API stream comes as an error event, raised as `anthropic.APIStatusError`. The `try` has to enclose both the `with` block and the loop that reads the text:

```python
client = anthropic.Anthropic()

try:
    with client.messages.stream(
        model="claude-opus-5-6",
        max_tokens=1024,
        messages=[{"role": "user", "content": "Engine stalls at idle. What should I check?"}],
    ) as stream:
        for text in stream.text_stream:
            print(text, end="", flush=True)
except anthropic.APIStatusError as e:
    if e.type == "overloaded_error":
        print("\nOverloaded:", e.api_message)
    else:
        raise
```

Testing `e.type` picks out the overload, `e.api_message` carries the API's message, and `raise` passes every other error on. The SDK does not retry after an error event.